**Q: Could you walk me from EBIT down to the cash flow that actually gets discounted, the way Anthropic's initiating-coverage skill defines it?**

The figure you are after is unlevered free cash flow (UFCF). The valuation reference for the initiating-coverage skill, in the equity-research plugin of Anthropic's financial-services repository, builds it from EBIT (earnings before interest and taxes) like this:

```
EBIT
× (1 - Tax Rate)
= NOPAT (Net Operating Profit After Tax)
+ Depreciation & Amortization
- Capital Expenditures
- Increase in Net Working Capital
= Unlevered Free Cash Flow (UFCF)
```

Tax is applied to EBIT first, which produces NOPAT. Depreciation and amortization are then added back, while capital expenditures and any increase in net working capital are subtracted.